A logistics company runs a freight-booking agent on the Claude API. It checks carrier rates, customs forms and warehouse slots through dozens of tools, and on complicated shipments it runs out of room before the booking is finished. The developer wonders what is filling the space, since the customer's messages are short.

Two things the customer never sees take up the context window, which is the amount of text Claude can work with in a request. One is the tool definitions, the schemas describing each tool. The other is the pile of `tool_result` blocks, which carry tool outputs and accumulate turn after turn. An agent with many tools or many turns can use up its context mid-task. Claude Platform addresses this with tool search, programmatic tool calling, prompt caching and context editing, each acting at a different point in the pipeline.